The `--quiet` and `--yes` flags are not interchangeable when purging the now-closed Claude Science desktop app on Windows. In version 0.1.73 and later, the following form keeps the default data folder (`%USERPROFILE%\.claude-science\`) if the data directory is outside it:

```
claude-science uninstall --purge --quiet
```

That holds when `--quiet` is given without `--yes`. Versions earlier than 0.1.73 reject `--yes` and then remove nothing.